While breaking down token usage by key in the Claude Console, the developer of a used-bike marketplace spots an entry named **Managed Agents**. Nobody on the team gave a key that name, and she wants to know where the traffic comes from.

The marketplace writes listing descriptions with Claude Managed Agents (beta), starting sessions with a workspace key. Usage from sessions started with a workspace key or by a deployment is reported under a service account that Anthropic creates and manages in that workspace, with an ID of the form `svac_...`.

The Usage page (`platform.claude.com/spending/api-usage`) shows this account in two ways. When **Group by** is set to **API key**, its usage carries the label **Managed Agents**. In the **Account** filter, it is listed by its `svac_...` ID, so that ID is what she should look for when filtering.